The list size limit of 1,000 ranges on a Claude IP allowlist affects large replacements made through the Admin API (beta). The usual order is to add new ranges before removing the ones that they replace, but a full list has no space to carry both sets together. Make room first. You can remove ranges that nothing uses, or combine several ranges into one broader range.